Task 4 (Chart Generation) of the initiating-coverage skill, in Anthropic's anthropics/financial-services repository, depends on four inputs. The company research document from Task 1 is needed for 9 charts. The financial model from Task 2, with all 6 tabs, is needed for 8 charts. The valuation tabs that Task 3 adds to the model are needed for 6 charts, and access to external market data is needed for 2 charts.